**Q: Adding a PDF to a Claude Managed Agents session. Should `type` be "pdf"?**

No, set it to `"file"`. On the Claude API's beta Add Session Resource endpoint, `POST /v1/sessions/{session_id}/resources`, `type` is a required body parameter and its value is the literal string `"file"`. Anthropic's own example mounts a PDF receipt and uses exactly that value:

```json
{
  "file_id": "file_011CNha8iCJcU1wXNR6q4V8w",
  "type": "file",
  "mount_path": "/uploads/receipt.pdf"
}
```

Because `type` is required, include it in the body even though `file_id`, the ID of your previously uploaded file, already points to a file. Of the three fields shown here, only `mount_path` can be left out.